Diego administers the database for an online tutoring service and is adding a column that records which Anthropic organization each deployment uses. He had planned an integer column, assuming the identifier would be a plain number.

An integer column would not hold the value. The identifier comes from the Claude API's Get Current Organization endpoint, `GET /v1/organizations/me`, which describes the organization tied to the API key making the request. In the `OrganizationInfo` object it returns, the `id` field holds the ID of the organization as a string in UUID format, a hyphenated identifier like the one below.

```json
{
  "id": "12345678-1234-5678-1234-567812345678",
  "name": "Organization Name",
  "type": "organization"
}
```

Diego switches the column to one that stores a UUID string and saves the `id` value from the response there.